**Q: Our Claude Code numbers look nothing like the examples I've seen. What makes usage differ so much between teams?**

The Claude Code ROI guide in Anthropic's claude-code-monitoring-guide repository names four factors behind actual usage patterns. Workflow complexity is the first, ranging from simple bug fixes to architectural reviews. Developer preferences matter too, since some people use "ultrathink" for complex analysis while others prefer iterative conversations. Project phase is another, whether initial development, maintenance or refactoring. The last is team collaboration patterns, meaning individual work versus pair programming with Claude. The guide advises using telemetry data as input to your organization's own value assessment framework, and it notes that its own metrics and examples come from limited sample data and hypothetical scenarios.